The TLS-terminating load balancer or ingress in front of the `cma-server` Service, which fronts self-hosted Claude Managed Agents servers on Kubernetes, has four rules about how it relays traffic. It must pass request paths and headers through unchanged. It must pass responses through unbuffered. It must never cache a response. And it must never resend a `POST` that a server has already accepted.